**Pre-launch checklist: a long-running codebase migration on Claude Opus 4.8**

Run through these items before starting an agent on the Claude API that will port a large repository from one framework to another over many tool calls.

**1. Confirm that the model suits the job.** Claude Opus 4.8 is particularly strong in long-horizon agentic work, knowledge work, vision, and memory tasks. A migration across many files and steps falls under the first of these.

**2. Decide whether thinking should be on.** Claude Opus 4.8 leaves thinking off unless the request asks for it. To enable adaptive thinking, set it explicitly:

```text
thinking: {type: "adaptive"}
```

Leave this out, and the migration runs without thinking.

**3. Set effort to `xhigh`.** Effort is the parameter that trades the model's intelligence against the tokens it spends. Extra high, written `xhigh`, is the best setting for most coding and agentic use cases.

**4. Treat `max` as a trial.** If the migration proves to demand a lot of intelligence, test `max` on it. That level can improve performance in some use cases. It might also show diminishing returns for the additional tokens, and Claude Opus 4.8 can sometimes overthink at this setting.

**5. Make the output budget large.** At either `xhigh` or `max`, the max output token budget should leave Claude Opus 4.8 room to think and act across its tool calls and its subagents (the helper agents to which it hands parts of the work). Begin with 64k tokens and tune the number from there.